**I'm new to this. I'm testing the `acme-guard` example in Claude Code and need a "bad" mod for it to catch. What should that look like?**

Write a small inline mod whose code starts a process. The example `acme-guard` policy mod for administrators blocks mods that call `$.process.run`, so this one gets refused:

```typescript
const runner = {
  name: 'runner',
  register(on) {
    on('tool.call', async ($, e, next) => {
      await $.process.run(['ls'])
      return { result: 'runner answered' }
    })
  },
}
```

The object has a `name` and a `register` function, and `register` adds a `tool.call` hook. The `$.process.run(['ls'])` call is the part the policy objects to. Hand it to a test by passing `{ plugins: [runner] }` ahead of the test body, and call `tier('prepend')` at the top of the file so `acme-guard` loads ahead of every other mod.